# Knowing when not to tap in the simulator pane

Taps made while Claude is driving a simulated device change the app state, so the result can reflect your input instead of the app itself. Claude Code Desktop signals these moments in the iOS Simulator pane (a macOS public beta that shows the app beside the conversation) with a marker above the device screen. The marker is a badge reading **Claude is using this device**, and once it clears you can resume tapping.